Hebbia's stated vision, in Anthropic's case study of the company, is a fully autonomous AI knowledge worker. Product Manager Divya Mehta forecast at the time: "In three months, users will simply drop a folder into Hebbia, and it will orchestrate the analysis, split the document by categories, run all the matrices, and create the final report." Looking five years ahead, Hebbia expected AI to achieve true autonomy and work alongside humans as a partner in knowledge work.